**Two end dates for standalone access: December 16, 2026 and January 8, 2027**

December 16, 2026 was the general cutoff, and January 8, 2027 was the cutoff for Enterprise. Both dates mark the end of access to the standalone Claude Science desktop app from Anthropic. The app itself is closed, but Claude Science continues as part of Claude, so someone who wants to use Claude Science should look for it in Claude rather than in the old desktop application.